For a conference demo booth, a speaker is building a C# console app in which Claude answers attendees' .NET questions. Useful tools already run on a server at `https://learn.microsoft.com/api/mcp`, and he wants Claude to have them without rewriting each one.

The Anthropic C# SDK implements Microsoft's `IChatClient` interface, so tools from the MCP C# SDK (`ModelContextProtocol`) work with it directly. An `McpClient` connects to the remote MCP server, `ListToolsAsync` retrieves its tools, and `ChatOptions` carries them into `GetResponseAsync`:

```csharp
using Anthropic;
using Microsoft.Extensions.AI;
using ModelContextProtocol.Client;

AnthropicClient client = new();

IChatClient chatClient = client.AsIChatClient("claude-opus-5-6")
    .AsBuilder()
    .UseFunctionInvocation()
    .Build();

McpClient learningServer = await McpClient.CreateAsync(
    new HttpClientTransport(new() { Endpoint = new("https://learn.microsoft.com/api/mcp") }));

ChatOptions options = new() { Tools = [.. await learningServer.ListToolsAsync()] };

Console.WriteLine(await chatClient.GetResponseAsync("Tell me about IChatClient", options));
```

At the booth, each attendee's question replaces the sample string, and `options` is passed along with it so that the server's tools are offered.